`~~` placeholders, which stand for tool categories in a shareable Claude Cowork plugin (for example `~~project tracker`), are off by default in Anthropic's create-cowork-plugin skill. The skill tells Claude not to use or ask about them unless the user explicitly says people outside their organization will use the plugin. Claude may mention the option when the user seems to want external distribution, but it is told not to raise it proactively with AskUserQuestion, which the skill uses for putting questions to the user.